**Can I stub the approval step with `result: "allow"` for now? The paused tool calls in my Claude Managed Agents prototype are slowing me down.**

No, a client should never answer `allow` to every paused call. A call pauses when its event has `evaluated_permission: "ask"`, and it needs a real decision. In TypeScript, put that decision in an `approve()` function that you write yourself, which asks a person or applies your own rule, then send the outcome:

```typescript
await client.beta.sessions.events.send(session.id, {
  events: [
    {
      type: "user.tool_confirmation",
      tool_use_id: event.id,
      result: (await approve(event)) ? "allow" : "deny",
    },
  ],
});
```

Here `event` is the paused tool event from the stream, and its `id` becomes `tool_use_id`. When nobody is watching the run, the answer is `deny`.